**Why does my Claude response start mid-tag with `"total_revenue">`? I prefilled the opening of an XML report, and the reply is missing `<report>`.**

That is expected. On models that support prefilling (writing the start of the `Assistant` turn yourself), Claude continues from exactly where your text ends and doesn't repeat it. With the full XML template in the user turn, a prefill like this:

```xml
<report>
    <summary>
        <metric name=
```

is followed by a response that begins like this:

```xml
"total_revenue">$842,567.00</metric>
```

The missing tags are the ones you supplied, so the complete report is your prefill followed by Claude's continuation.

This pairing of template and prefill isn't available on Claude 4.6 and later models or Claude Mythos Preview, which don't support prefilling. Use structured outputs on models that support it, or system prompt instructions, for those.